**`localdns.json` for a new AKS node pool**

`localdns.json` is a saved copy of Microsoft's LocalDNS configuration template with its top-level `mode` changed to `Disabled`. Passing `--localdns-config ./localdns.json` to `az aks nodepool add` creates a pool without LocalDNS, a per-node DNS proxy that AKS might enable automatically. Self-hosted Claude Managed Agents needs this in `closed` and `gateway` egress modes, where a sandbox able to reach LocalDNS won't start. Every pool that can run sandboxes or the egress gateway must have it off.